**`jwt_issuer` in SPIRE Server**

`jwt_issuer` is read from `server.conf` and copied into the `iss` claim of each JWT-SVID (signed JWT workload identity) that SPIRE Server issues. During Workload Identity Federation with the Claude API, Anthropic looks for a registered federation issuer that matches this claim. The value should be the public URL of the OIDC Discovery Provider, the helper that publishes the trust domain's signing keys:

```text
server {
    jwt_issuer = "https://oidc-discovery.prod.example.com"
    # ...
}
```

Register the identical URL with Anthropic.